A systems administrator at an accounting firm registered the firm's own Entra (Azure AD) app for the Claude Office add-in. On the first test, sign-in stops with `AADSTS50011`.

The Entra app guide in Anthropic's claude-for-msft-365-install plugin identifies this code as a redirect URI mismatch. One of the two required URIs is missing, or it was added under the wrong platform.

In the Entra admin center, she opens the app's *Authentication* page and checks that both URIs are present:

```
brk-multihub://pivot.claude.ai
https://pivot.claude.ai/msal-redirect.html
```

Both must be under the **Single-page application** (SPA) platform, not Web and not Mobile/desktop. The first serves the nested app authentication (NAA) broker in desktop Office and Outlook web. The second is the SPA fallback for Excel, Word and PowerPoint on Office for the web, which don't inject the NAA bridge.